**Does Zoom Number Management have its own host, separate from api.zoom.us?**

No. The Number Management reference in the Zoom plugin for Claude (`partner-built/zoom-plugin` in `anthropics/knowledge-work-plugins`) gives the base URL as `https://api.zoom.us/v2`. Every endpoint path it lists begins with `/number_management/`, so a full request URL is the base URL followed by that path. Listing phone numbers, for example, combines the base with `/number_management/numbers`:

```
GET https://api.zoom.us/v2/number_management/numbers
```

The same prefix covers peering numbers, SMS campaigns, SMS consent policies, the phone plan and the settings endpoints. For authentication details, the reference points to a separate file, `authentication.md`.